**Updates for desktop extensions**

Desktop extensions receive their updates directly through the extension marketplace. A desktop extension is an installable package that runs a Model Context Protocol (MCP) server locally on the user's machine for Claude Desktop. Marketplace distribution of updates, along with one-click installation, is part of what keeps the infrastructure overhead of desktop extensions minimal.